**Why did MCP bother with formal contributor ranks?**

SEP-2148, "MCP Contributor Ladder" (created 2026-01-15, now Final and kept as a historical record), gave five needs that arose as adoption of the Model Context Protocol grew:

1. **Contributor development:** people lacked a visible path from first contribution to project leadership.
2. **Trust building:** merge rights and other high-privilege responsibilities are earned over time through commitment and good judgment.
3. **Organizational diversity:** several organizations contribute, and the project must avoid organizational capture.
4. **Scalability:** Core Maintainer bandwidth is limited, so authority has to be delegated.
5. **Recognition:** defined roles acknowledge contributors' effort and encourage sustained engagement.

The proposal also named the cost of having no ladder: advancement decisions become ad-hoc, potentially inconsistent and opaque to the community.